`budget_tokens` is a parameter of extended thinking in the Claude API, and it comes with requirements of its own that a request has to satisfy. Anthropic documents those requirements on the extended thinking page, `https://platform.claude.com/docs/en/build-with-claude/extended-thinking.md`, together with the feature's other parameters and usage examples. Adaptive thinking is a separate topic on Claude Platform with a separate page, so questions about `budget_tokens` belong with extended thinking.